Kenji, a recruiter for engineering roles, is curious whether his LinkedIn connections prefer take-home exercises or live interviews. He plans to put it to a vote, and he does not want wording that nudges people toward his favorite answer. The skill `linkedin-neutral-poll-post`, included in the LinkedIn Posts Skills - Automations.app plugin on the Claude marketplace, designs a neutral LinkedIn organic poll, meaning an unpaid one, together with the text that accompanies it. The listing gives the purpose as exploring a professional question.

It also sets a limit: the skill does this without treating a convenience sample as representative research. A convenience sample is made up of whoever is easy to reach. In Kenji's case that is the people who happen to see his post and vote, not a representative selection of engineers.